**Q: I'm new to MCP tunnels in Claude Enterprise. I assumed the certificate authority gets created once per tunnel, and a second cluster's setup token just reuses it. Is that right?**

No. Every install that uses a setup token adds a certificate authority (CA) to the tunnel. An install here means one deployment of the tunnel stack on a cluster or host. If your first cluster used a setup token and your second cluster uses one as well, the tunnel ends up with two CAs, and two is the most that a tunnel can hold.

An added Docker Compose host works differently. You don't run setup on it, and it uses the first host's server certificate and CA. For clusters, the recommended approach is to share your own CA between them.